`kotlin-mcp-client-0.1.0-all.jar` is the runnable JAR of the Kotlin client from the Model Context Protocol (MCP) "Build an MCP client" tutorial. `./gradlew build` produces it under `build/libs/`, and `java -jar` runs it with one argument, the path to an MCP server. That path can point to a `.jar` for a JVM server, a `.py` file for a Python server, or a `.js` file for a Node server. Running straight from Gradle with `./gradlew run --args="path/to/server.jar"` is an alternative.

```bash
./gradlew build

java -jar build/libs/kotlin-mcp-client-0.1.0-all.jar path/to/server.jar # JVM server
java -jar build/libs/kotlin-mcp-client-0.1.0-all.jar path/to/server.py  # Python server
java -jar build/libs/kotlin-mcp-client-0.1.0-all.jar path/to/build/index.js # Node server
```